Spend controls in Claude Enterprise (usage-based billing) work together, each with its own job. Spend limits decide where usage pauses. Model settings change how quickly members get to those limits. Spend limit increase requests give members a way to keep going. With model settings, the choice is who decides which model to use: the organization can set model choice centrally or leave it with members, and the controls support either approach.